Hannah keeps a change log for her university department's Slack setup. Whenever a script removes a Claude Tag Bundle from a channel, she wants the log entry to record what kind of event happened and exactly which link was removed.

The response from Detach Bundle, the beta Claude API organization endpoint `DELETE /v1/organizations/claude_tag/bundles/{bundle_id}/targets/{target_id}`, carries both pieces. It is a `BetaClaudeTagDeletedBundleTarget` object. Its `type` field has the value `"bundle_target_deleted"`, and its `bundle_target_id` field is a string with the identifier the Bundle Target had. A Bundle Target is the attachment of a Bundle to a Slack channel or Slack workspace, and its identifier starts with `btgt_`.

Hannah's script can write `type` into the event column and `bundle_target_id` into the subject column of her log.